Cache diagnostics on the Claude API is reachable from C# without the beta client path: the Anthropic C# SDK exposes it on the non-beta `client.Messages.*` endpoint. Code for the feature involves the `CacheControlEphemeral` and `ContentBlockParam` types. The request refers to a previous message by id, using the `PreviousMessageID` member of the `Diagnostics` setting, in the form `Diagnostics = new() { PreviousMessageID = ... }`.